Every Monday, a backend engineer at a recipe startup has to tell the founders what the company spent on the Claude API, and she would like a single terminal command that prints the numbers. The Get Cost Report endpoint, `GET /v1/organizations/cost_report`, returns an organization's Claude API costs in USD, aggregated into daily buckets, and curl is enough to call it:

```bash
curl -G https://api.anthropic.com/v1/organizations/cost_report \
    -H 'anthropic-version: 2026-10-21' \
    -H "Authorization: Bearer $ANTHROPIC_API_KEY" \
    -d 'starting_at=2024-10-30T23:58:27.427722Z'
```

She replaces the timestamp with the start of the period she cares about. One caution applies before she builds on it: this endpoint belongs to the legacy Usage and Cost API. Because her script would be a new integration, the recommended endpoint is `GET /v1/organizations/analytics/cost` in the Usage and Cost Analytics API.